Email alerts about a customer-managed key (CMEK), the encryption key you hold in your own key management service, cover only one cause of failure on Claude Platform. For a revoked or disabled key, Anthropic usually emails the organization members who can manage encryption keys; on Claude Platform on AWS and Claude Models on Google Cloud (Anthropic managed), it usually emails the person who completed setup instead. For an unreachable key management service, no one is told. CMEK comes through Enterprise Frontier Safeguards (beta) or Enterprise Data Controls.